**Checklist time: before I call `/v1/sessions` in Claude Managed Agents, what do I need to have ready?**

Three things:

1. The ID of an agent you created earlier with `POST /v1/agents`. The agent is the stored definition of model, system prompt, tools, MCP servers and skills.
2. An environment, the template that defines how the container for tool execution is provisioned.
3. Initial instructions for the agent.

Combining them gives you a session, which is a stateful interaction with the agent. A session produces an event stream, so plan for your code to consume a sequence of events from it.